The verify gate, `verify-gate.sh`, is a Claude Code hook in Anthropic's GitHub repository anthropics/cwc-long-running-agents that guards a results file. The user creates this file in their own project. Its default name is `test-results.json`, and `RESULTS_FILE` overrides that name. Any shape is acceptable for the file, since the hook cares about only two things: that the file exists, and that the agent opened evidence, such as a screenshot or console log, before touching it.